**Branch names that say what the work is**

Looking at her repository, a mobile developer finds several branches named with random word pairs and cannot tell which one holds the login fix. She had been renaming each branch herself after starting a session.

Those branches came from local Code sessions in Claude Desktop. Version 1.19367.0 (2026-07-07) added descriptive branch names for local Code sessions, in place of the random adjective-noun names. The name is derived from the user's first message. That makes the opening message the one that matters: starting with "Fix the login timeout on the settings screen" gives the app a clear subject to draw the branch name from, while a vague greeting gives it little. The change was made for local sessions.